To see TRES Finance balances as of an earlier date, a user can turn on Time Capsule and export the Asset Balances report. The output keeps the Asset Balances columns while showing balances rebuilt for the chosen past date. The TRES Finance report catalog calls this output the Historical Balance Format (`HISTORICAL_BALANCE`) and notes that it is not a standalone UI report.